`output_config.effort` belongs to a short list of request settings to keep consistent between calls when you rely on Claude's prompt caching. The others are `tool_choice`, image usage, and the thinking configuration. Two of these come with an explicit warning: changing `tool_choice`, or changing whether images are present anywhere in the prompt, invalidates the cache, and a new cache entry then has to be created.